**Allocating seats and limiting spend in Claude for Government**

Capping the amount an organization may draw from its billing account, or checking that account's balance, is done by a Claude for Government tenant administrator on the Billing page, a tab visible only to tenants it is available to. Sharing out a billing account's pool of seats among the organizations it funds is a separate task, handled on the Seats page of the same tenant admin portal.